**Where is the next-page cursor?**

*I'm writing a pagination loop for Compliance API Security posture results and can't find a cursor. Also, is there a roll-up route that gives totals across all our orgs?*

You can delete the loop. The response from `GET /v1/compliance/organizations/{organization_id}/security_posture` is not paginated, so one call returns the organization's `controls` array in a single body.

There is no roll-up route on this endpoint either. It has no subresources, neither for a summary nor for a single control, and each call reads exactly one organization. To cover several organizations, send one request per organization, using a Compliance Access Key that covers each of them. If you want totals, such as a count of controls by `rating`, compute them in your own code from the `controls` entries that you received.